In Claude Code, `command not found: claude` and `'claude' is not recognized` are PATH errors. PATH is the list of directories a shell searches for commands, and the remedy for both messages is to fix it. A related message, `Native installation exists but ... is not in your PATH`, is resolved by adding the install directory to PATH. The same step applies on Windows when the PowerShell installer completes but `claude` is not found or shows an old version, and in that case a new terminal has to be opened afterwards.